A Claude user with several workflows to teach, such as applying brand guidelines and checking slide decks, has to decide between one all-purpose custom skill and several focused ones. A custom skill is a user-created package that teaches Claude a workflow. Anthropic recommends the second approach: each purpose gets a skill of its own, and no single skill tries to cover everything. Among the best practices for skills in Claude, this one is named "Organize by purpose."